**How to ask the advisor for shorter guidance in the prompt**

In the Claude Messages API, the beta advisor tool (`advisor_20260301`, beta header `advisor-tool-2026-03-01`) connects an executor model, which does the task, to an advisor model, which reads the conversation and offers strategy. These steps shorten the advice using prompting alone.

**1. Speak to the advisor.** Your system prompt and user messages both reach the advisor as quoted context about the executor's work. A third-person description of how the advisor should behave is followed far less reliably than a sentence addressed to it.

**2. Put the line in the user message.** Among the placements Anthropic tested, this one worked best:

```text
(Advisor: please keep your guidance under 80 words. I need a focused starting point, not a comprehensive plan.)
```

Have your agent framework add it as a prefix one time and leave it in place.

**3. Undershoot your real limit.** The word count is a soft constraint, and the advisor may go past it. Request roughly 80 percent of the length you can actually accept. If 100 words is your ceiling, ask for 80.

**4. Expect more calls.** In Anthropic's testing the line also raised how often the executor consulted the advisor. Total cost fell anyway, because the extra consults were each shorter.

**5. Add timing guidance.** Combine the brevity line with system-prompt instructions that tell the executor when to call the advisor, for example before substantive work and again when the task seems complete. That pairing gives the strongest tradeoff between cost and quality.